# Design note: a disk cache for skills loaded over MCP

**Scope.** This note describes a cache for a host application that loads Agent Skills from servers through the MCP Skills extension (`io.modelcontextprotocol/skills`). A skill is a directory holding `SKILL.md` and optional supporting files, each read with `resources/read`.

**What goes in.** The extension recommends that hosts cache verified content on demand. A file enters the cache after it was needed, fetched and verified. Hosts must not retrieve files ahead of need, so the cache is not filled on connection, listing, or approval.

**Integrity on disk.** A disk cache must follow one of two designs:

| Design | Requirement |
| - | - |
| Protected store | The model, its tools, and other users cannot modify the files, and the files stay immutable. |
| Checked store | The cached bytes are verified on every access. |

If the model's tools can write to the cache location, only the checked store complies.

**Location.** Cached files must be excluded from the paths where the host discovers filesystem skills. A cached `SKILL.md` therefore never shows up as a local skill.

**Origin.** The MCP origin of each cached file must be preserved, and it must survive a restart. Origin also matters at load time: the host must tag loaded content with the server it came from and bind resource reads to that server with a label that the host assigns. A read that crosses to another server needs explicit approval for that call, and the approval names both servers.

**Skill size.** Hosts must support skills of up to 512 files or 16 MiB, `SKILL.md` included, and may accept larger ones. Servers should stay within those same limits.